**Troubleshooting: an approved call ran against different state than the reviewer saw**

*Applies to:* Claude Managed Agents (beta, header `managed-agents-2026-04-01`) sessions with async tools, where the agent makes tool calls from scripts.

**Symptom 1: The call used a file whose contents were not the ones you inspected.**
Your confirmation applies to the input of the call and nothing more. It does not freeze or vouch for the files the call reads. During the wait, other calls are able to modify those files.

**Symptom 2: The command ran in an unexpected directory or with unexpected settings.**
The cause is the same. The shell's working directory and its environment variables can both be altered by other calls between the request for confirmation and your answer, and shell state falls outside what you confirmed.

**Symptom 3: The session kept changing things although a confirmation was pending.**
This is expected. A pending approval stops one call. The agent itself, any other scripts it has, and the other calls in the same script may all go on, though the server can delay a call. With a custom tool, holding the call until you allow it is your client's responsibility.

**Symptom 4: A later call started ahead of an earlier one.**
Calls do not form a queue behind a waiting call. Once you allow a call it can start, even if a call issued before it has not been confirmed yet.

**What to change:** Plan for any ordering, and assume that files and shell state may differ at run time from what they were when the confirmation request appeared. When you review a request, remember that you are allowing the input shown and not the surrounding state.